**I've always written headers in our Claude Desktop config as one comma-separated string, like `Name=value`. A colleague says that's no longer valid. Is it just a style thing?**

Your colleague is right, and it affects behavior. Claude Desktop v1.40609.0 (2026-08-27) deprecated two forms, the `"Name=value,…"` string and the `["Name: value", …]` list, for four keys: `inferenceCustomHeaders`, `otlpHeaders`, `otlpResourceAttributes` and `bootstrapHeaders`. The replacement value is a JSON object:

```json
{"Name": "value"}
```

The old forms were accepted until October 7, 2026, 12:00 PM Pacific Time. After that, a string or list value is rejected as malformed, and no headers are sent. For `otlpResourceAttributes`, no resource attributes are sent.